**Q: So I ran `claude update`, it chugged along for a bit, then said "Failed to install native update" and something about "attempt 3/3: aborted". What happened?**

The link to the download server closed while Claude Code was fetching its binary, and retrying didn't rescue it. The full message looks like this:

```text
The connection dropped while downloading the update (attempt 3/3: aborted). Check your network — proxies sometimes cut off large downloads.
```

Inside the parentheses you get two details: the attempt that failed (`3/3` here) and the underlying network error (`aborted`). Both `claude install` and `claude update` can print this message. The `Failed to install native update` text in front of it comes from `claude update`. Your first move is to run `claude update` again.